Priya has had Claude Code installed for a month and still uses it for one thing, renaming variables. She suspects it can do more, but she stares at the empty prompt and can't think of what to type.

The Claude Code prompt library is meant for this moment. It is a collection of prompts to copy and paste into Claude Code, tagged by task and role, for exploring ways of working you haven't tried or for when you're unsure where to start.

Its prompts are starting points rather than scripts. Before sending one, Priya replaces details such as file names and numbers with her own. She copies this entry:

```text
write tests for app/parsers/feed.py, run them, and fix any failures
```

Her project has no `app/parsers/feed.py`, so she swaps in the path of her own invoice module and then sends it to Claude Code.